A solo copyright lawyer has a gap between two client calls and is deciding whether it is long enough to get an AI tool ready for her practice. She also doubts that a short setup could capture how she really works.

The ip-legal plugin in Anthropic's claude-for-legal repository addresses both questions in the closing note of its cold-start-interview skill, the interview that writes a practice profile describing the user's IP practice. The note claims: "Ten minutes of setup gets you a working profile. A month of use gets you one that reads like you wrote it yourself."

The two figures are the note's own claim. It ties the improvement to use: tuning a position when a skill's output feels off, asking for changes such as "update my playbook to prefer X," running `/cold-start-interview --redo <section>` for one part, or editing the config file directly.